Finding permission rules for one tool got easier on December 12, 2025, when pressing `/` inside the `/permissions` command started filtering rules by tool name. On that date, a user wondering why the autoupdater was off could find the reason in `/doctor`. Opus 4.5 also began using thinking mode by default, with the thinking mode configuration relocated to `/config`. These changes made up Claude Code version 2.0.67.